**Q: I assumed that the more design guidance I give Claude, the better, so I always paste in the whole aesthetics prompt. A coworker mentioned "isolated prompting." Why would I ever give it less?**

A narrower prompt gives faster generation times and more predictable outputs, according to the Claude Cookbook guide "Prompting for frontend aesthetics" (October 21, 2025), whose Python notebook uses `claude-sonnet-5-5`.

Isolated prompting means replacing the full aesthetics prompt, which covers typography, color, motion and backgrounds at once, with one of two narrower kinds of guidance:

- A prompt about one design dimension: typography, color or motion.
- A prompt that locks in one particular theme, such as the guide's Solarpunk example.

The full prompt still works well for general use. Isolated prompting is for the cases where you want targeted control over the result.